Kenji's script passes a long lint report to Claude after each edit in Claude Code, with a rule at the very end: never touch the generated schema files. Claude seems to know only the opening lines of the report.

The script is a Claude Code hook, and its output has passed the 10,000-character cap that applies to each `additionalContext`, `systemMessage` and `initialUserMessage` string and to plain stdout. Over that limit, Claude Code saves the output to a file in the session directory and replaces it with the file path and a preview of up to the first 2,000 characters. `PreCompact` stdout is the exception to this handling. Claude Code doesn't ask Claude to read the saved file, so text past the preview may go unseen.

Anything Claude must always see has to stay within the cap. Kenji trims the report to a summary under 10,000 characters, rule included.